Claude Opus 5.6 and Claude Sonnet 5.6 stream token estimates with every thinking `display` value, `"summarized"` included. The estimates are the `estimated_tokens` values that the Claude API's `thinking-token-count-2026-05-13` beta header adds to `thinking_delta` events, and `display` is the setting that selects what thinking text is shown. Other models are more limited. They give estimates with any `display` value apart from `"summarized"`, such as `"omitted"`.